A streamed Claude response can finish as a refusal even though the fallback list still has models to try. Retrying the request with streaming turned off is one remedy, and dealing with the refusal yourself is the other. The cause lies in how client-side fallback, the beta Claude Platform SDK middleware that retries refusals on listed models, works in a stream: it can't continue without a credit token, and certain refusals have none.